**Timeline: from Claude Code 2.1.110 to 2.1.111**

These are selected changes across two releases of Claude Code, Anthropic's terminal coding agent, including one change that was undone in the very next version.

**Version 2.1.110**

- A push notification tool arrived. Claude can send mobile push notifications when two things are enabled together: Remote Control and the "Push when Claude decides" config.
- Remote Control clients, meaning mobile and web, gained working `/context`, `/exit` and `/reload-plugins` commands.
- Resuming with `--resume` or `--continue` began bringing back unexpired scheduled tasks.
- The Bash tool stopped accepting arbitrarily large timeout values and started enforcing the documented maximum.
- SDK and headless sessions began picking up `TRACEPARENT`/`TRACESTATE` from the environment, which links them into distributed traces.
- Non-streaming fallback retries were capped.

**Version 2.1.111**

- The retry cap from v2.1.110 was reverted. Anthropic's changelog gives the reason: the cap "traded long waits for more outright failures during API overload".
- Claude Opus 4.7 received the `xhigh` effort level. Effort is the setting that tunes speed against intelligence, and `xhigh` lies between `high` and `max`. Users could reach it through `/effort`, `--effort` or the model picker, while other models fall back to `high`.

The retry cap therefore lasted one release, appearing in 2.1.110 and being removed in 2.1.111.